**`default_inference_geo`**

`default_inference_geo`, part of a Workspace's `data_residency` configuration in the Claude API, is the inference geo applied when requests omit the geo parameter. Its values are `"global"` and `"us"`, and it is `"global"` if left unset. One constraint ties it to `allowed_inference_geos`, the Workspace's permitted geos: the default must be a member of that list, except when `allowed_inference_geos` is `"unrestricted"`. A Create Workspace body (`POST /v1/organizations/workspaces`) that satisfies the rule:

```json
{
  "name": "Workspace Name",
  "data_residency": {
    "allowed_inference_geos": ["global", "us"],
    "default_inference_geo": "us"
  }
}
```